`find_case_from_reference` and `extract_case_references` appear among the tools of the Descrybe Connector, which the Descrybe Legal Engine plugin in the Claude marketplace provides for research in U.S. primary law. Per the plugin's listing, the connector can find cases from citations or from messy references, and it can also extract authorities from text that has been pasted in.